"Double it, to be safe" is the whole plan that the developer of a home-repair advice app has for asking for more Claude API capacity. Nobody has checked how close the app comes to its present ceilings.

The Usage page of the Claude Console (platform.claude.com/spending/api-usage) replaces that guess with data. Alongside its token and request charts, it provides two separate rate limit charts: **Rate Limit - Input Tokens** and **Rate Limit - Output Tokens**. Each visualizes metrics for a given rate limit, for example the one for a single model.

From these charts the developer can see how much headroom remains for growth, identify when usage might be hitting its peak, learn how to improve caching rates, and work out which rate limits to request. The request itself is made on a different Console page, Rate limits.